Bram, a site reliability engineer, gives Claude Code an odd chore that none of the more specialized agents is meant for, and the work goes to an agent simply called `claude`. He sees the same name when he dispatches a background session, and wonders what it is.

`claude` is one of Claude Code's built-in agents. It is the catch-all, used when a task doesn't fit a more specialized agent, and it has every tool available to subagents. It has no model of its own: when Claude spawns it as a subagent, it follows the subagent model order.

The same agent is the default for a dispatched background session. Bram shouldn't assume one fixed permission mode there, because the mode it starts in depends on how the session was started.